**Our eval suite is slow. Must it run after every single patch that keeps Claude's thinking blocks valid?**

No. In a Claude API preserved-thinking migration, on models such as Claude Mythos 5.1 or Sonnet 5.5 and later, re-running the quality eval applies under two conditions: an eval exists, and the change is one of the kinds that affect behavior. It also isn't the first measurement. Start with the pair diff, which is `prefix_diff.py` run on the two requests where the conversation's thinking first broke. Once that first-break pair is clean, re-run the replay probe on the same conversations, and re-run the eval if both conditions hold. A fix that moves the eval is recorded and, unless it was made for safety, reverted.